**Memory notes in Claude Tag**

Memory notes are the entries that make up Claude Tag's memory, and Claude can use them in later threads. Claude writes one on its own when it learns something that should still apply once the current thread is over. Typical subjects are a preference, a convention, who owns what, or a correction. People can shape the notes directly too: anyone in the channel may ask Claude to add a note, correct a note, or remove a note. There are two kinds, channel notes and workspace notes.